**EFS, ZDR and the promptable distinction**

The distinction between promptable offerings (open-ended instructions and output) and non-promptable offerings (instructions, output or both reliably limited) becomes relevant on Claude Platform when you offer your own customers Enterprise Frontier Safeguards (EFS) or, on certain models, zero data retention (ZDR). It carries the most weight in three situations. You want to serve end customers, meaning your own customers, who aren't eligible. Your product uses Claude in more than one way, such as a recap and a chat. Or you plan to change what end customers can enter or see.